**Path-based routing, the alternative SEP-2243 passed over**

Path-based routing puts request data in the URL path, as in `/mcp/<method>`. SEP-2243, the Model Context Protocol proposal created 2026-02-04 for the Streamable HTTP transport, chose HTTP headers instead but acknowledged two advantages of paths. Many web frameworks, including Flask, Express, Django and Rails, have built-in support that needs minimal configuration. URL paths are also typically logged by default, which makes debugging easier. The SEP has Final status and serves as a historical record, while the current MCP specification is authoritative.